**Step 0 of Common Room's account-research skill: the `Me` object**

Step 0 of the `account-research` skill in the Common Room plugin is titled "Load User Context (Me)". In it, Claude is told to fetch the `Me` object, which supplies the user's title, role, personas and segments. The step also sets a default scope: all queries run against the user's own segments, called "My Segments", unless the user asks for a broader view.